**I'm halfway through a Claude Desktop Code session and want to hook up an outside tool. Do I have to start over, and where's the button?**

There's no need to restart, since connectors (MCP servers with a graphical setup flow) can be added before or during a session. In a local or SSH session with a Claude account, click **+** next to the prompt box, then go by what the menu shows:

* **Add connectors**: select it to open the connector directory.
* **Connectors**: select it, then **Browse connectors**.
* Neither entry: click **Plugins** in the sidebar, where connectors and plugins are listed together in one directory.

These steps apply to local and SSH sessions. Cloud sessions are a separate case, and **Connectors** can be grayed out in a WSL session.